Every morning Owen, a release engineer, tells Claude in Slack the same three things: install our runtime, deploy to staging, and read a public website that needs no login. He'd like each session to start already prepared.

A Claude Tag environment, which an Owner creates and chooses for the channel, carries three parts that match his list:

- **Setup script**: a Bash script whose installs, such as a runtime or a database client, are on disk before Claude starts work.
- **Environment variables**: values every session should see, such as a deployment target or a feature flag, written as `KEY=value` pairs, one per line.
- **Network access level**: web access without a credential.

His variables might read:

```
DEPLOY_TARGET=staging
NEW_CHECKOUT=on
```

API keys and tokens stay out of this list. They belong in a connector, never in an environment variable.